A part-time lifeguard hears that her leisure centre's staff can now ask an AI assistant about the rota. She is curious what it will show her: only her own shifts and leave, or the same view her manager gets?

The answer follows from her role in Planday. According to its listing in the Claude marketplace, every action in the early-access Planday integration for Claude respects the user's existing Planday permissions. Managers access only manager-level data, and employees see only their own information. The listing adds that no data is surfaced that would not normally be available to that user inside the Planday app. As an employee, the lifeguard would see her own information when she asks Claude, while her manager's requests are limited to manager-level data, matching what each of them can already reach in Planday.